"Escalate and check upstream" is where compliance dies, according to a skill for reviewing AI vendor contracts. When a flagged term involves vendors stacked in layers, above all training-on-data, data retention, subprocessor changes or liability, Claude is told to do the check instead of noting "check upstream terms." That means searching the contract for language that passes obligations down to lower providers, quoting and verifying what turns up, drafting a specific redline if nothing does, and rating the gap's severity. This four-step flow-down test belongs to `vendor-ai-review` in Anthropic's claude-for-legal repository.